**Can I treat any idle as "done" once all workflow runs have ended?**

*All my runs show `workflow_run.status_ended` and the session went idle. Surely the stop reason doesn't matter at that point?*

It does matter. In Claude Managed Agents (beta), after a dynamic workflow run ends, the agent still has to read the run's ending notice, a message from the server that never appears on the stream, and take a turn on it. Three kinds of `session.status_idle` tell you nothing about whether that has happened:

- `requires_action`
- `budget_reached`
- `retries_exhausted`

None of these signals that the work is complete, even with zero open runs. The one that does is an idle with `stop_reason` `end_turn` and no run open, since the session holds that idle back until the agent has read the notice.